# Decision guide: which limit to apply in a self-hosted Claude Agent SDK deployment

The Claude Agent SDK has four known limitations that affect long or wide agent runs. Start from what you need to bound and choose the matching control.

**A whole session must stop eventually.** The SDK offers no top-level session timeout. The available bound is a turn count: set `maxTurns` in TypeScript or `max_turns` in Python, and the agent stops after taking that many turns.

**One subagent must not run on indefinitely.** No wall-clock deadline exists for an individual subagent either. Give each one a `maxTurns` value in its `AgentDefinition`.

**A subagent might go silent.** The environment variable `CLAUDE_ASYNC_AGENT_STALL_TIMEOUT_MS` configures a stall watchdog, which fires when a subagent stops producing output. It covers stalls only and is not a total-runtime deadline, so it does not replace the turn cap.

**A host must not run out of RAM.** Each session is its own `claude` CLI subprocess, and memory use grows over a long session. Either cap session length or recycle subprocesses periodically.

**A job splits into many parallel pieces.** Launching a large number of subagents in parallel, a fanout, can hit rate limits. Send the work in smaller batches instead of one wide dispatch.

| Need | Control |
| - | - |
| Bound a session | `maxTurns` (TypeScript), `max_turns` (Python) |
| Bound a subagent | `maxTurns` in `AgentDefinition` |
| Detect a silent subagent | `CLAUDE_ASYNC_AGENT_STALL_TIMEOUT_MS` |
| Contain memory growth | Session length cap or periodic recycling |
| Stay under rate limits | Smaller subagent batches |